**Sizing the train slice**

The train slice in an eval hill-climb is the set of cases whose transcripts the analyzer reads each round to propose changes to a Claude-powered app. It needs enough failures to reveal a pattern, somewhere between a handful and a couple dozen. The right way to reach that count is to make train large enough, keeping the draw random. Hand-picking the worst cases is the wrong way. Once the slice is drawn, the analyzer remains free to concentrate on the failing cases inside it.